Marcus, a recruiter, watches a friend at another company pick a hands-off approval option in Claude Cowork. Back at his own desk, he opens the mode selector and that choice is missing, though both companies are on Claude Team plans.

The option is "Automatically approve" mode, and an organization setting decides whether it shows up. On Team and Enterprise plans, **Allow "Automatically approve" mode** in **Organization settings > Capabilities** controls whether members can use the mode in Cowork. It is on by default, so members have the mode unless the organization turns it off. With the setting off, "Automatically approve" doesn't appear in members' mode selector, which matches what Marcus sees. To get the mode back, he can ask whoever manages his organization's settings to check **Allow "Automatically approve" mode** and turn it on.